"Talk to Claude" is the control in the prompt box that starts a Claude Code voice call, a beta feature on Pro, Max, Ultra, and Team plans. Open a Claude Code session in Claude Desktop or at claude.ai/code, click it, and begin speaking; clicking "End call" hangs up. Claude Mobile works differently: open a cloud session, tap the voice mode icon (a sound wave symbol), and tap the X when finished. Should that icon be absent from the cloud session, update the app.